**Responses without a string `error` from the PAR and token endpoints**

The `error` string is not present in every failure response from the pushed authorization request (PAR) and token endpoints of Claude Platform OAuth (beta). Some responses use another format, which might not be JSON. They occur when `auth.claude.com` rate-limits a request or has an outage, when the `grant_type` is unknown, and when a parameter is too long. An app handles such a response by its HTTP status.